A headless bot that wants a Zoom meeting's raw audio or video cannot subscribe to it straight after joining if it is built on the Zoom Meeting SDK for Linux. Raw data access needs explicit permission there, which sets it apart from the Zoom Video SDK. The call that has to come before any audio or video subscription is `StartRawRecording()`. This rule is stated in `meeting-sdk/linux`, a skill of the partner-built Zoom plugin published in Anthropic's knowledge-work-plugins repository on GitHub.

```cpp
record_ctrl->StartRawRecording();
// NOW you can subscribe to audio/video
```